`claude_code.token.usage` is the Claude Code telemetry metric for token usage. According to Kashyap Coimbatore Murali's Claude Code ROI guide, it breaks down three ways: input tokens, described as code the user provides for analysis; output tokens, described as code Claude generates; and model type, since different models have different costs. The guide introduces the metric after stating that Claude Code, unlike fixed subscription tools, has variable costs based on usage patterns.